**I figured `param.Null` covers every case where a request needs `null`, nested objects included. Have I got the Anthropic Go SDK wrong?**

Partly. The SDK has two helpers for an explicit JSON `null`, and the type of the field tells you which to call. `param.Null[T]()` is for a `param.Opt[T]` field, the type used for most optional primitives. When the field is a struct of type `T`, call `param.NullStruct[T]()`. In this example, `p` is a request struct with an optional string `Name` and a struct field `Point`:

```go
p.Name = param.Null[string]()       // 'null' instead of string
p.Point = param.NullStruct[Point]() // 'null' instead of struct

param.IsNull(p.Name)  // true
param.IsNull(p.Point) // true
```

A single check, `param.IsNull`, reports true after either assignment.